A Claude SDK call can come back as a refusal, and not as an error, even after several models were tried. This happens when every model declines: the response is the final refusal in the chain. Before reaching that point, the original request was passed from one listed model to the next, and the process would have stopped at the first answer. Client-side fallback, a beta SDK middleware, works this way.